Plugins in anthropics/knowledge-work-plugins, according to the repository's README, extend Claude Cowork, where the user sets the goal and Claude delivers finished, professional work. With a plugin, users tell Claude four things: how they like work done, which tools and data to pull from, how to handle critical workflows, and what slash commands to expose. The README gives the aim as better and more consistent outcomes for the team.